The same Docker Compose setup for a community theater's script-analysis tool runs on an x86 server and on an ARM machine. Its volunteer maintainer wants one command that lists background agent jobs on either host.

In self-hosted Claude Managed Agents these jobs are workflow runs, the background executions of agent-written scripts under dynamic workflows (beta). From the directory that holds `docker-compose.yml`, run:

```bash
docker compose exec cma-server sh -ec '
  case "$(uname -m)" in x86_64) plat=linux_amd64 ;; aarch64) plat=linux_arm64 ;; esac
  exec "/opt/cma-server/bin/$plat/cma-server" sched -config /etc/cma-server/config.yaml runs'
```

The `case` line reads `uname -m` and selects the binary's folder: `linux_amd64` for `x86_64`, `linux_arm64` for `aarch64`. The `runs` argument lists open runs with their session and run IDs. Changing it to `end-run <session-id> <run-id>` ends one run, and `end-run <session-id> --all` ends all of that session's runs. Ending is final, as the run cannot be resumed.